One quoted exchange shows a moving company's estimate agent taking an odd action, yet Gareth can't tell what the customer had said ten messages earlier. He wants the complete conversation before he decides whether the agent misbehaved.

He can get there from the risk detection finding itself in Claude Managed Agents. An expanded finding presents its evidence under **From the transcript** as excerpts. To read the whole session:

1. Open one of the excerpts.
2. Click **Open session**.

With the full session in view, Gareth can compare it with the description under **What Claude found** and the fix recommended under **What to do**. The extra reading matters most if he suspects that the flag is a mistake, because dismissing a flagged session can't be undone.